Not every job in Claude Code calls for computer use, the broad and slow option in which Claude operates apps on screen. Automating a web-based task in a browser is the role of Claude in Chrome. Linking Claude to structured tools and APIs is done with MCP. Keeping the Bash tool's filesystem and network access isolated is handled by sandboxing.